**Q: Our third-party (3P) Claude Desktop config has `enduserAttribution`, and it's recording a configuration warning. What does the key do, and is it broken?**

It isn't broken. Version 1.25927.0 (2026-08-04) corrected the spelling to `endUserAttribution`. The old spelling is still accepted but records a configuration warning, so rename the key.

Claude Desktop v1.24012.0 (2026-07-21) introduced it for 3P deployments. It shows the signed-in user's identity in the sidebar, account menu, and Code tab, and it includes that identity as the OpenTelemetry `enduser.id` attribute on telemetry sent to your configured collector. Administrators can turn it off, and an existing static `enduser.id` is kept. In the nested v2 bootstrap response, v1.25927.0 also moved `endUserAttribution` under `workspace`, a breaking change.